With the exhibition open, a museum's digital team is finished with the agent runs that drafted its audio-guide scripts. They want the final run frozen so that it stays readable but unchanged, and they want a dozen trial runs gone altogether.

Claude Managed Agents has a separate session operation for each wish. Archiving makes a session read-only. Deleting permanently removes the session along with its event history, its container (the isolated instance where the agent's tools execute) and its checkpoints. With the `ant` CLI:

```sh
ant beta:sessions archive --session-id "$SID"   # the final run
ant beta:sessions delete  --session-id "$SID"   # each trial run
```

Neither step can be taken back. Archiving is not a pause button, since it is not reversible, so the team should archive only once no further edits to the scripts are wanted from that session.